Consider an application on the Claude API that has a large stack of documents to process. One model can hand that bulk processing to cheaper models instead of doing all of it itself, so most of the tokens are charged at the cheaper rate. The models that receive the bulk work are called workers, and the model that delegates to them is the orchestrator. This division of labor is the orchestrator-worker pattern, one of two common multimodel patterns on Claude Platform.